Claude Docs lets a team share and edit a document directly in Claude. A doc, such as a new hire's first-week plan, cannot be opened by other people until its owner shares it. To do that, the owner clicks Share, adds the people involved, such as the hiring manager, and gives them edit access. Those people can then edit the doc or leave a comment on it.